**Kubernetes and Docker Compose side by side: starting sandboxes at the end of a self-hosted Claude Managed Agents restore**

Late in a database restore of self-hosted Claude Managed Agents, the server runs without its sandboxes so that the restored records can be corrected first. Bringing the sandboxes back takes a different command on each platform, but the consequence is the same. The `/workspace` files of every session created since the backup are permanently deleted, and turning idle cleanup off doesn't prevent it. Save the files that you want before you continue. On either platform, any workers that you stopped are started first.

| | Kubernetes | Docker Compose |
|---|---|---|
| Where to run it | Top directory of the old release's archive | Your first terminal |
| What it does | Deploys the sandbox chart, which restarts the dispatcher | Starts the rest of the stack |
| How often | Once per environment | Once for the stack |

Kubernetes:

```bash
helm upgrade cma kubernetes/chart --namespace cma -f cma-values.yaml --wait
```

Here `cma` is both the Helm release name and the namespace, and `cma-values.yaml` is the sandbox values file. Each environment supplies its own three values.

Docker Compose:

```bash
docker compose up --build -d
```

The terminal matters. The second terminal, which you pointed at the server as a client, would pass your client's variables to the server if you ran `docker compose` there.

Both paths end with the same test: start a session and ask the agent to run a command. A command that runs means that clients can be started again. If it doesn't run, the clients stay stopped while you troubleshoot the deployment.

"Old release" means the release that the backup came from. When you restore without changing releases, it is simply the release that you run.